For more detail than the claude.com marketplace listing gives, the address to visit is academy.claude.com/help/mcp, a page on Anthropic's free learning site. The listing offers that address as the place to learn more about the tool set that lets Claude search and show courses, lessons, tutorials, and use cases, namely the Claude Academy connector.